A university's systems administrator manages Claude on an Enterprise plan. The admissions office is a group synced from the identity provider, and she wants a form-summary plugin pre-installed for that office alone. She isn't sure that synced groups can be targeted.

They can. Manually created groups and SCIM-provisioned groups from the identity provider both appear in the group picker and work the same way. With the Owner role, or a custom role that includes managing the organization's libraries, she sets group-level plugin access like this:

1. In Organization settings > Plugins & skills, click the "Inventory" tab.
2. Click the menu button at the end of the plugin's row.
3. Click "Group access…".
4. Click "Add groups" next to Install targeting.
5. Select the admissions group and choose "Installed by default."